A new hire on a logistics team has heard that the repository ships some ready-made routines for Claude, but he doesn't know where to find them or how to run one. He works in the Code tab of the Claude Desktop app, where the slash command list gathers everything in one place. Typing `/` in the prompt box shows four kinds of entries: built-in commands, his own custom skills, project skills that live in the codebase, and skills contributed by any installed plugins (reusable add-on packages for Claude Code). The team's routines are project skills, so they appear there. When he picks one, it shows up highlighted in the input field. He then types his task after the highlighted entry and sends the message the same way as any other prompt.